Moving a Claude API conversation from a newer model to an older one can lose its thinking blocks, because the API discards any block the receiving model cannot read. Two models for which this covers all predecessors are Claude Fable 5.2 and Claude Mythos 5.2: no earlier-released model reads their thinking. A history built on either one therefore reaches an earlier model with those blocks dropped.